A call center supervisor wants her agents to begin each Claude chat on the same model and effort level, shift after shift. At present each agent's next chat opens on whichever model they last used. The agents share a custom role in the company's Claude Enterprise organization.

Custom roles that set their own default model have the Always start with the default model and effort level switch in the role editor. It makes new conversations begin on the default model and effort level instead of the last selection. Her admin does the following:

1. Click the agents' role to edit it.
2. Select the "Models" tab and choose a default model for the role.
3. Turn on Always start with the default model and effort level.
4. Click "Save role."

Agents can still change model and effort within a conversation.